# Review notes on a draft rollout plan: Claude Desktop data export in Claude for Government

An agency is replacing staff laptops, and an administrator drafted a plan for using the Claude for Government setting "Export and import between computers". The reviewer's comments follow each draft line.

*"Export is already available, so members can start today."*
The setting is off by default. Someone must enable it before members can export a zip file of data such as chats, Cowork tasks, files, projects, and memory, and import it on the new laptop.

*"Enable the feature from Claude Desktop."*
Use the admin portal in a web browser instead. The path is Settings, Config, Product availability. Open the setting there, turn its switch on, and select Save changes.

*"Schedule a policy push so that devices receive the change."*
Remove this step. Claude Desktop looks for changes at launch and while it runs, so nothing has to be sent to devices.

*"The encrypted archive is transferred by the service."*
Both claims are wrong. The zip has no encryption, it does not travel through the Claude for Government service, and members decide where to save it.

*"The file is not tied to our deployment."*
It carries the ID of the tenant, the agency's deployment, as a label. The import compares that ID with the tenant that the member is signed in to.

*"Any old laptop can move to any new one."*
Add two requirements. The old and new computers must have the same operating system, and each needs an up-to-date Claude Desktop.